**Q: HTTP 200 means success, so why is Claude Code treating it as an error?**

```text
API returned an empty or malformed response (HTTP 200) — check for a proxy or gateway intercepting the request.
```

The status reports success, but the body isn't a Claude API message. This error appears after a streaming request failed and Claude Code retried it without streaming. That non-streaming retry came back with a success status and unusable content, commonly an HTML error or sign-in page, an empty body, or JSON in another format.

The usual source is a proxy, gateway, or network sign-in page answering in the API's place. Claude Code doesn't retry the request again, and the turn ends with this error.